Priya, a release manager at a tutoring startup, is filling in the release notes for a mobile app with live video lessons. She needs to write down which version of the video package the app ships with, and she is tempted to copy the number from the name of the downloaded file.

A record in the Zoom plugin, a partner-built Claude plugin in Anthropic's knowledge-work-plugins repository, shows why that number may be wrong. Its Video SDK Flutter troubleshooting notes, written from freshly crawled docs and a local package archive, recorded a version mismatch. The archive filename indicated `2.4.0`, while the package's `pubspec.yaml` and its changelog content showed `2.3.10` references.

Priya opens her own archive and reads the version given in `pubspec.yaml` and in the changelog, since in the case the notes recorded, those said `2.3.10` even though the filename said `2.4.0`.